**When `ContextualVectorDB.load_data` skips contextualization**

`ContextualVectorDB.load_data`, a Python method in the Claude Cookbook guide "Enhancing RAG with Contextual Retrieval" (September 13, 2024), makes two checks before asking Claude to generate context for chunks. If embeddings and metadata are already in memory, it returns immediately. If the file `./data/{name}/contextual_vector_db.pkl` exists, it loads the database from disk and returns. In any other case it contextualizes all chunks, embeds them and saves the database.

```python
if self.embeddings and self.metadata:
    print("Vector database is already loaded. Skipping data loading.")
    return
if os.path.exists(self.db_path):
    print("Loading vector database from disk.")
    self.load_db()
    return
```